**Q: Am I right that in the corporate-legal closing-checklist skill, an item can be blocking without being on the critical path?**

Yes. The critical path analysis in the closing-checklist skill, from Anthropic's claude-for-legal repository, starts from the statement "Not all blocking items are equal." Its example compares two items that are both blocking. A consent that takes 30 days to get is critical path. A good-standing certificate that takes 2 days is not. What separates them is the time needed to complete each one. In the skill's status report, the critical path means the item or items that push the close date if they slip.